**When a key or a bucket blocks a flagged message read**

The Safety Cases API lets an organization read a flagged message, a request known as a message read. Resources that the customer controls, namely a customer-managed key (CMEK) and a storage bucket, can refuse that read. The refusal arrives as a 400 error, and the field `error.details.error_code` identifies what happened.

With `cmek_key_disabled`, the customer-managed key is the resource that refused. With `storage_bucket_unreadable`, the bucket is. The third code, `customer_storage_refusal_unattributed`, says that either the key or the bucket refused and that Anthropic can't determine which one, so both need to be examined. In each case you correct the cause and send the read again. An error that survives the fix should go to your Anthropic account team.

This 400 differs from a 400 on every Safety Cases API request. When nothing succeeds at all, the checks are whether the Compliance API is on and whether each request includes the `anthropic-version` header.

A customer-managed key also matters for 503 errors. For a 503 in general, the response is to retry later. When one message read keeps returning 503 and the workspace has a customer-managed key, check that key. Claude Platform on AWS has one more explanation: a message sent before the workspace started using its safety data bucket can go on returning 503.

If the message remains unreadable, investigate it by another route. A workspace with a Case bucket may hold the message's Transcript there, and the Safety Case file records its location in `transcripts[].object_key`. Without a Transcript, your own logs are the source to use.